**One of my Claude Code teammates wrote a plan and is still sitting in plan mode, and the lead has nothing to approve. What happened?**

Check the teammate's tool result for this error:

```text
Failed to write the plan approval request to the lead's inbox — plan not submitted; try again
```

If it's there, Claude Code couldn't write the teammate's plan submission, called the plan approval request, to the lead's mailbox file, so the lead of the agent team never received the plan. The teammate remains in plan mode until a resubmission succeeds. Ask it to submit the plan again, since contention for the inbox lock is transient. Should that fail too, confirm that the disk has free space and that your user can write to `~/.claude/teams` and the files beneath it.